Month-end for finance manager Giles follows a tiring pattern. He describes his spreadsheet to Claude in a browser, copies a suggested formula back into Excel, builds the charts himself, and then pastes bullet points into PowerPoint one slide at a time for the board pack.

Two products put Claude inside those applications. Claude in Excel provides AI-powered formulas, data analysis and chart creation within Excel, so the number work happens in the spreadsheet program. Claude in PowerPoint generates and edits slide decks directly inside PowerPoint. Giles would use Claude in Excel for the formulas, the analysis and the charts, then turn to Claude in PowerPoint to produce the deck and revise it. Both are productivity suite integrations that he can raise with his Claude Enterprise administrator.